**Q: New to batches on Claude Platform. A few requests in my batch came back refused. Do I have to rerun the whole thing?**

No, only the refused requests need another attempt. A refused request is one that the model declined, and the retry pattern for batches on Claude Platform takes two steps. Begin by going through the first batch's results and finding the requests that were refused. Then send those requests to another model in a second batch. The second batch differs from the first in two ways: it contains the refused requests you picked out, and it targets a different model. Anthropic's refusals and fallback examples cover this under "Retrying refused batch requests."